**I listed my tunneled server under `mcp_servers` in Python. What else goes in the request?**

Add a `tools` entry of type `mcp_toolset` whose `mcp_server_name` repeats the `name` you gave the server, and send everything through `client.beta.messages.create()` with the MCP connector beta. This Python SDK call to the Messages API targets a private server called `echo` behind an active MCP tunnel (research preview):

```python
client = anthropic.Anthropic()

response = client.beta.messages.create(
    model="claude-opus-5-6",
    max_tokens=1000,
    messages=[{"role": "user", "content": "Greet the on-call team with the hello tool."}],
    mcp_servers=[
        {
            "type": "url",
            "url": "https://echo.YOUR_TUNNEL_DOMAIN_HERE/mcp",
            "name": "echo",
        }
    ],
    tools=[{"type": "mcp_toolset", "mcp_server_name": "echo"}],
    betas=["mcp-client-2025-11-20"],
)

print(response)
```

Replace `YOUR_TUNNEL_DOMAIN_HERE` with your tunnel domain, and make the call in the workspace where the tunnel was created.